# Why Workspace usage ended just above the configured cap

A team sets a spend limit on its Workspace in the Claude Console, runs a big asynchronous job, and finds the total a little higher than the limit. Many requests were being processed concurrently and at high throughput, which can carry spending slightly past the configured amount. This is a known limitation of Message Batches, the request groups created with the Message Batches API.